**lpm-skills, the default registry**

lpm-skills is the default registry named in the `registry-browser` skill of the Legal Builder Hub plugin, which Anthropic publishes in anthropics/claude-for-legal. A registry is a collection of community skills that the browser searches. This one holds 14 legal project management skills. The skill describes them as practice-agnostic and calls the registry a "Good starting point." It also leaves space for other registries to be added as the ecosystem grows.